**Requesting a conversation summary through InvokeModel**

An application that calls Claude with the InvokeModel API on Amazon Bedrock (bedrock-runtime) can ask for a conversation summary at a time it chooses. The request body is where the beta, `compact-2026-09-04`, has to go. Sixteen models qualify: Claude Fable 5.2, 5.1 and 5; Claude Mythos 5.2 and 5.1; Claude Opus 5.6, 5.5, 5, 4.8, 4.7 and 4.6; Claude Sonnet 5.6, 5.5, 5 and 4.6; and Claude Haiku 5.5. This beta feature is called on-demand compaction.